**When `ANTHROPIC_API_KEY` is required in GitLab CI/CD**

`ANTHROPIC_API_KEY` is required when a Claude Code job in GitLab CI/CD (beta) uses the Claude API. It is not used for Amazon Bedrock or for Google Cloud's Agent Platform. Those providers rely on provider-specific environment variables, such as `AWS_REGION` or the project and region variables for Google Cloud's Agent Platform. An Agent Platform job can set them like this:

```yaml
variables:
  CLOUD_ML_REGION: "us-east5"
  CLAUDE_CODE_USE_VERTEX: "1"
  ANTHROPIC_VERTEX_PROJECT_ID: "$GCP_PROJECT_ID"
```